**A configuration warning at every launch after a policy change**

The morning after Yusuf updates a retail chain's managed configuration, store managers report a warning each time they start Claude Desktop, and some devices seem to have lost their settings. He had added `installedUpdateEnforcementEnabled` and `installedUpdateEnforcementHours` to the third-party (3P) deployment. With `disableAutoUpdates` set, these keys make the app restart itself after IT installs a newer version and set how long it waits.

The order of rollout matters. A version from before these keys were supported can show people a configuration warning at every launch. It can also reject the managed configuration that holds the keys and ignore the device's own configuration too. Administrators should add the restart keys only after devices have a version that supports them. Yusuf takes the keys out, distributes a supporting version to the stores, and then adds them again.